A clinical operations manager receives a folder of trial records and papers from a colleague and plans to copy the whole thing into her forecast's input directory. One small JSON file in it is unfamiliar, and she wants to know whether it could change how the run behaves.

The file's name and location decide that. In a run of the clinical-trial-forecast skill, from Anthropic's anthropics/life-sciences repository, a file called `project.json` at the top of the `uploads/` folder replaces the run's setup step. The skill's README mentions this under its warning that text in the user's files can steer the agents, alongside the advice to use trusted sources. With a run folder at `~/trial-forecast`, the path to look for is `~/trial-forecast/uploads/project.json`. If she wants the normal setup step, she leaves that file out and copies records into `uploads/records/` and documents into `uploads/docs/`.